Omar, a freelance developer, sees a one-line notice that Claude Code's shell call was stopped. It names a category but not the address Claude tried to reach, and he can't judge the call without seeing it.

The notice comes from auto mode, in which Claude Code's classifier blocks tool calls that it judges irreversible, destructive, or aimed outside the environment. The command or URL behind a denial can be read in three places:

- **The Recently blocked tab:** in the terminal, he runs `/permissions`, selects the tab and highlights the action's row.
- **A hook:** a `PermissionDenied` hook captures the exact input programmatically, as `tool_input`.
- **The conversation:** he finds the tool call itself. If it appears shortened or folded into a summary line, `Ctrl+O` opens the transcript viewer.